**Progressive disclosure in agent design**

Progressive disclosure is the practice of showing an agent only short descriptions of its skills and tools and loading each one in full when it is needed. Context is disclosed through skills, and tools are disclosed through tool search. In "Building agents: When to fold subagents into your main agent loop" (October 22, 2026), Anthropic describes orchestrator-subagent designs, in which a coordinator directs agents that have their own context windows, as reasonable, but says progressive disclosure in one loop can often be more effective. It gives three reasons.

The first is shared context. In a longer-running agent, the context from several tasks should sit in the main context window. An agent that has seen the result of each earlier step can connect those results, which Anthropic says yields richer outputs and better insights than a set of summaries returned by subagents. There are also fewer context windows and fewer lossy handoffs.

The second is the prevention of context bloat. A single agent can handle a wide variety of tasks without all of its context being loaded immediately into one long system prompt, which removes the main reason teams previously split work across subagents. Anthropic reported reducing Claude Code's system prompt for more advanced models by over 80%, including cuts related to progressively disclosing skills and tools.

The third is model capability. According to Anthropic, starting with Opus 4.5, models became able to manage far more in a single loop than most teams expected. Thinking cannot be turned off on Opus 5.5 and Fable 5.1, and recent models increasingly narrate their progress and check their work as they go, making some harness elements redundant. A simpler loop also moves more easily to the next model: in migrations Anthropic helped customers with, rigid multi-agent structures were often what stopped the new model from doing more of the work.